**Decision guide: is this generated security patch too much?**

A patch can remove a vulnerability and still be unfit to ship. Anthropic's guide "Using LLMs to secure source code" (May 27, 2026), which concerns work with Claude Opus, describes two forms of excess. The questions below help a reviewer tell them apart when looking at a candidate diff.

**Where did the diff come from?** If it came from the patch skill in Anthropic's `defending-code-reference-harness` repository, it is one of a set. That skill consumes the output of triage, the step that deduplicates findings and ranks them by severity, and produces one candidate diff per finding. An independent reviewer agent checks each of them.

**Does it change more code than the fix needs?** Refactoring, drive-by cleanups and reformatting are the extras to look for. When a patch is too invasive, simplify it by prompting for the smallest change that fixes the root cause, with all three excluded. The guide gives two reasons: minimal patches are easier to review, and they are less likely to introduce new bugs.

**Does it restrict more behavior than the fix needs?** One team in the guide called this its most common patch failure. Its recommended patches tended to be as restrictive as possible, to the point of breaking connections with other services. In the team's words, "It would address the issue, but break the dependencies that allow the service to work in the first place." Running the original test suite against the patched code is the check that the guide assigns to broken or over-restrictive patches.